**My hook returns "allow" for our MCP tools, so in a Cowork cloud session with auto mode on, those calls are approved and go straight through, right?**

Not since Claude Code 2.1.314. On October 30, 2026, that release changed how auto mode in Cowork cloud sessions treats a hook that allows an MCP (Model Context Protocol) tool call. The hook's allow was made to count as no answer at all. The decision then falls to the auto mode classifier or to a permission prompt. The change was stated for auto mode in Cowork cloud sessions and for MCP tool calls, so expect your hook's approval not to settle those calls there.